# Troubleshooting: an update to a Claude Tag Bundle credential does not go through

**Situation.** You called the Claude API's beta Update Bundle Credential endpoint to change a Bundle credential, a secret that a Claude Tag Bundle holds for an outside service, and the reply was not HTTP 200. Work through these checks.

**Is the credential read-only?** Look at the boolean `read_only` on the credential object. Anthropic's example of a successful update shows `"read_only": false`. A credential with `read_only` set to true is changed in claude.ai, so make the edit there.

**Are the identifiers in the right places?** The path is `/v1/organizations/claude_tag/bundles/{bundle_id}/credentials/{credential_id}`. The Bundle's value starts with `capp_`, as in `capp_011CZkZjLP1cWxj5EtMmdgbq`, and the credential's starts with `apc_`, as in `apc_01SvpyRQK3nN6eH9uhRA7n1q`. A credential object, recognizable by `"type": "bundle_credential"`, shows the first as `bundle_id` and the second as `id`.

**Do the headers match Anthropic's example request?** It sends four:

```
Content-Type: application/json
anthropic-version: 2026-10-21
anthropic-beta: experimental-claude-tag-2026-10-21
Authorization: Bearer $ANTHROPIC_API_KEY
```

The first marks the body as JSON and the last authenticates with your API key as a bearer token. The middle two give the API version and the Claude Tag beta name.

**What does the error body say?** The endpoint's own codes arrive in `error.details.error_code`. They include `credential_read_only` and `credential_auth_required` with HTTP status 400, and `api_key_scope_missing` with HTTP status 403. General HTTP errors can also occur. A refusal of any one field means that no field was stored.